Clearing every hold at once when a suspension is over is a mistake in a Linked billing app (Claude Platform OAuth, in beta). A held connection, the record linking one customer to your app, is one whose refresh token must not be sent. The stored reason is either `lost` or `invalid_grant`, and only the second lets you lift the hold at that point. In Python, check `hold_reason` and then clear `on_hold`. The equivalents are `HoldReason` and `OnHold` in C# and Go, and `holdReason` and `onHold` in TypeScript, Java and PHP.